**Two Lists, Two Orders: Shortlist and Diffs in Claude API Cost Optimization**

A report from the `/claude-api cost-optimize` workflow presents cost levers (individual ways of reducing spend per completed task) in two lists that are sorted on different principles.

| | Ranked shortlist | Proposed changes |
|---|---|---|
| Form | A table | One numbered diff per lever |
| Sorted by | Savings ceiling | Application order |
| Label | A caption on the table | A status tag on each diff |

The shortlist answers the question of how much each lever could save. Its columns are `Lever | Type (free win / tradeoff) | Savings ceiling | Data source (measured / usage logs / code estimate)`, and the ceiling is given in whatever unit tier the data can support.

The proposed changes answer a different question: what goes in first. Numbering starts with the free wins, which lower cost without touching output quality. Effort and budgets come next, and model choice comes last. Each change is tagged *applied and measured*, *proposed* or *needs an eval*. Keeping each lever in its own diff means that an effect on cost or quality can be credited to exactly one lever.

The two orders can disagree. If dropping a model tier has the highest ceiling for a project, it heads the shortlist, yet its diff is numbered after prompt caching and after any `effort` change. A reader who took the table as a sequence would apply a quality tradeoff before the free wins. To block that reading, the table carries the caption "ranked by savings ceiling, not application order."